`@JsonPropertyDescription` attaches a description to one field or getter method in the JSON schema that the Claude Java SDK derives for structured outputs. Its class-level counterpart, `@JsonClassDescription`, describes the class as a whole. Both are Jackson annotations that take the description text as a string, and both are imported from `com.fasterxml.jackson.annotation`.

```java
import com.fasterxml.jackson.annotation.JsonClassDescription;
import com.fasterxml.jackson.annotation.JsonPropertyDescription;

@JsonClassDescription("The details of one published book")
static class Book {
    public String title;

    @JsonPropertyDescription("The year in which the book was first published.")
    public int publicationYear;
}
```